**Questions about `claude setup-token` and `CLAUDE_CODE_OAUTH_TOKEN`**

*I ran `claude setup-token`. Which file holds the token?*
None does. Claude Code prints the long-lived OAuth token to the terminal after you approve access in the browser, and it stores no copy. You have to copy the value and put it in the `CLAUDE_CODE_OAUTH_TOKEN` environment variable on each machine or job that should use it.

*Is the sign-in different from a normal login?*
No. The command opens the browser authorization flow that `/login` uses, against your claude.ai account. That account needs a plan that includes Claude Code, such as Pro, Max, Ultra, Team, or Enterprise.

*What is the syntax on Windows?*
It depends on the shell. PowerShell takes this form:

```powershell
$env:CLAUDE_CODE_OAUTH_TOKEN = "your-token"
```

CMD takes this one:

```batch
set CLAUDE_CODE_OAUTH_TOKEN=your-token
```

WSL follows macOS and Linux:

```bash
export CLAUDE_CODE_OAUTH_TOKEN=your-token
```

*The variable is set, so why does my `--bare` script not pick it up?*
Passing `--bare` runs Claude Code in bare mode, which doesn't read `CLAUDE_CODE_OAUTH_TOKEN`. Give that script `ANTHROPIC_API_KEY`, or configure an `apiKeyHelper`, a script whose output Claude Code uses as the credential.

*Will my MCP servers load with the token?*
Servers that you configure locally still work. Fetching claude.ai connectors is not possible with this token, and neither is establishing a Remote Control session.